**Large `max_tokens` fails without streaming in the Rust SDK**

*I raised `max_tokens` to 64,000 on a plain `create()` call in the Anthropic Rust SDK and got an error. I thought streaming was only for showing live text, which my batch job doesn't need.*

Streaming has a second role. The Anthropic Rust SDK (beta) returns an error when a reply with a large `max_tokens` value isn't streamed, so switch those requests to `create_stream()`. You don't have to process any events: add `.accumulate()` so the SDK builds the message, omit the event loop, and await `final_message()`.

```rust
let params = MessageCreateParams::builder()
    .model(Model::ClaudeOpus5_6)
    .max_tokens(64_000)
    .messages([question])
    .build();
let stream = client.messages().create_stream(params).accumulate().await?;
let message = stream.final_message().await?;
```

Your job receives only the finished message. The `question` variable is a `MessageParam`, such as one made with `MessageParam::user(...)`.